The connect token and your own certificate authority (CA) get opposite advice when one Claude Enterprise MCP tunnel is served from several clusters or hosts. Each install of the tunnel stack should have a unique connect token, so that revoking one leaves the others connected. Your own CA should be shared between clusters, because the tunnel holds at most two CAs, each install with a setup token adds one, and a CA replacement needs room.